**Can I get fast mode in Claude Code if my team runs Claude through Google Cloud?**

Yes. Anthropic's changelog announced on November 10, 2026 that fast mode in Claude Code, the alternative to standard speed, is now supported on Google Cloud. The supported model is Claude Fable 5.2, and three regions are covered: Global, US, and EU. Two conditions come with it. Your Claude Code install has to be version 2.1.322 or later, and if Google Cloud refuses fast mode, Claude Code falls back to standard speed. A team using Claude Fable 5.2 in any of those three regions, on a recent enough Claude Code release, can use fast mode on Google Cloud.